**Same text, but the Claude cache misses after I change request settings**

*My cached text is byte-for-byte identical. All I did was switch `tool_choice` on one call and attach a screenshot at the end of another. Only the text matters, surely?*

Settings matter too. For prompt caching to reuse a stored prefix, verify that these remain consistent between Messages API calls:

- `tool_choice`
- image usage
- the thinking configuration
- `output_config.effort`

Both of your edits are known invalidators. Altering `tool_choice` invalidates the cache, and so does a change in the presence or absence of images anywhere in the prompt. "Anywhere" covers a screenshot at the very end. In either case the API has to create a new cache entry, which is reported in `cache_creation_input_tokens`.